**The `count_tokens` endpoint on an LLM gateway**

`count_tokens` is the endpoint Claude Code uses for token counting, and it has no beta header pairing. An LLM gateway that exposes it gives developers exact token counts. One that omits it causes no error: Claude Code switches to an estimate based on character counts, and the `/context` command displays approximate figures. On a Claude apps gateway, Anthropic's self-hosted gateway, Claude Code can send a billed request to obtain the count instead.